Ninety days is the lifetime of the server certificate that MCP Tunnels (private beta) uses between Anthropic's backend and the MCP Gateway deployed in a private network, so renewal has to happen before that period runs out. A replaced certificate file is picked up without manual action, since the gateway checks the file at 30-second intervals and reloads it on any change. On Docker Compose, the renewal itself is done by the `setup` service's `renew-cert` command: `docker compose run --rm setup renew-cert --output=dir:/data`.